**Declaring a job finished too early**

A batch script marks its job complete as soon as the Claude Managed Agents session (beta) stops running, and it can be wrong. Dynamic workflow runs paused at the budget (`budget_reached`) or after an interrupt are still open, yet paused runs don't keep the session `running`. A run's ending is reported by `workflow_run.status_ended`. With every open run paused and none ended, the session can still report `idle`.